`next((b.text for b in response.content if b.type == "text"), "")` extracts the first text block from a Claude Messages API response in Python. The generator passes over `response.content` and keeps the blocks whose `type` equals `"text"`. `next` takes the `text` of the first match, and its second argument, an empty string, is the result when nothing matches.

```python
import anthropic

client = anthropic.Anthropic()

response = client.messages.create(
    model="claude-opus-5-6",
    max_tokens=16000,
    messages=[{
        "role": "user",
        "content": [{"type": "text", "text": "What is a termination clause?"}],
    }],
)
text = next((b.text for b in response.content if b.type == "text"), "")
```